In its base case step, the returns-analysis skill from Anthropic's anthropics/financial-services repository has Claude calculate nine metrics for a private equity deal: entry EV (enterprise value), equity invested, exit EBITDA, exit EV, net debt at exit, exit equity value, MOIC (multiple on invested capital), IRR (internal rate of return) and cash-on-cash. The step also shows a returns waterfall with four parts: EBITDA growth contribution, multiple expansion or contraction contribution, debt paydown contribution, and fee/expense drag.